**What type comes back after deleting a memory store on Bedrock?**

A `BetaManagedAgentsDeletedMemoryStore` object. The Claude API's beta Delete a Memory Store endpoint on Amazon Bedrock, `DELETE /anthropic/v1/memory_stores/{memory_store_id}`, returns it as confirmation that a `memory_store` was deleted. In the example 200 response, the object's `type` field reads `"memory_store_deleted"`, and it sits alongside `id` and `memory_store_id` fields. Receiving this object means the removal has happened. It can't be undone, and the deleted store's `memstore_...` ID is not available to any other memory store.